To give a coordinator a different set of subagents in the Claude Managed Agents beta, edit the coordinator agent first and start a session pointing at it afterward. Passing the list of delegates when calling `sessions.create()` is the wrong place, and so is adding them to `tools[]` as if they were tools. That list, known as the roster, belongs to the agent's own configuration, under the top-level field named `multiagent`.